A Skill's `description` decides when Claude triggers that Agent Skill, because Claude matches each request against it. The text must therefore state two things: what the Skill does and when to use it. The `pdf-processing` example gives one sentence to each:

```yaml
description: Extract text and tables from PDF files, fill forms, merge documents. Use when working with PDF files or when the user mentions PDFs, forms, or document extraction.
```